Eight tools cover notes when Claude is connected to a Mem knowledge base. Three are named for finding or reading notes: `list_notes`, `search_notes`, and `get_note`. Two are named for writing: `create_note` and `update_note`. The remaining three are `trash_note`, `restore_note`, and `delete_note`. All eight appear on the Claude Marketplace listing for Mem, the AI notebook.